**Q: When does the runner shut down in the Cloudflare Worker sandbox quickstart? Did they write a custom timeout?**

There is no custom policy. The Cloudflare Worker self-hosted sandbox demo in anthropics/claude-quickstarts uses the SDK's default idle policy. The runner, which is the per-session Durable Object that executes the agent's tools, exits 60 seconds after a `session.status_idle` event with `stop_reason: end_turn`. Any other event resets the clock. For example, if the session goes idle with `end_turn` and a different event arrives 40 seconds later, the runner does not exit at the original 60-second mark, because that event has reset the timer.